**Q: How old can an MCP webhook delivery be before I drop it? And won't that throw away late retries?**

Under the MCP Events extension (SEP-3415, created 2026-10-05, Final), a receiver SHOULD reject deliveries whose `webhook-timestamp` header, a Unix timestamp in seconds, is more than 5 minutes old.

Retries survive that freshness window because each retry attempt MUST regenerate the timestamp and the signature. A retry sent 20 minutes after the first attempt therefore carries a current timestamp and a signature computed over it. If you implement the server, sign at each attempt instead of resending the stored headers. The `webhook-id` header is the part that stays the same across retries of one message.